`AwsLambdaReceiver` is the receiver used in the AWS Lambda event receiver deployment scenario of the rivet-sdk skill, part of the partner-built Zoom plugin in anthropics/knowledge-work-plugins. A product-specific Rivet client is instantiated with this option:

```js
receiver: new AwsLambdaReceiver(...)
```

The exported Lambda handler then delegates to the handler obtained from this call:

```js
await client.start()
```

For local parity, the scenario uses API Gateway or serverless-offline.